To clear an optional `auth` setting on a Claude Tag `oauth2_jwt_bearer` or `gcp_service_account_key` credential, send `null` for it; for these two types, only the `auth` fields that you include are changed. Credentials of type `basic` and `bearer` get their entire `auth` object swapped out instead. Lists are never merged, so include every entry you want to retain in `allowed_hosts` or `path_prefixes`. A new name goes in `display_name`, and omitted fields stay as they were. This is how credential updates work in the Claude Tag API, in beta for Claude Enterprise organizations alone.